**I'm new to this. What actually happens on screen when Claude looks something up online? Do I just get a list of links?**

You get a written answer with links in it. When Claude uses web search, its feature for finding current information on the internet, you first see an indicator that Claude is searching the web. Claude then processes multiple sources to find the content relevant to your question.

The result is a conversational response that includes direct citations to the sources, source links for further reading, and relevant quotes when they are appropriate. How long a search takes may vary with the complexity of your query.